To write an installation setting through the Claude Plugins API, a Claude Enterprise administrator identifies two things in the URL: which Plugin, and who the setting is for. The Plugin is given by an ID beginning with `plugin_`. The recipient is either the word `organization`, for the organization-wide setting, or an ID beginning with `rbac_group_`, for one RBAC Group's own setting. These values fill the `plugin_id` and `target` path parameters of Set Plugin Installation Setting, whose path is `/v1/organizations/plugins/{plugin_id}/installation_settings/{target}`.